The advisor, not the client, is the intended reader of the briefing pack that one agent in Anthropic's anthropics/financial-services repository prepares ahead of client meetings, and there is no client-facing send. This limit is stated under the label "Not guaranteed" in the README for the Meeting Prep Agent (`meeting-prep-agent`) managed-agent template.